Working Groups in the Model Context Protocol (MCP) project continue their work through the whole release cycle under SEP-3398, the release cycle proposal accepted 2026-10-14. They keep drafting, prototyping, gathering community feedback and conducting internal reviews in every phase. One limit applies: a specification change meant for a later release remains in a proposal branch or pull request (PR) until the current release has been published.